After a prompt is spoken into Claude for iOS or Claude for Android, the words remain and the audio normally does not. The text version stays in the chat history, while Anthropic deletes the recording once speech has been converted. This is the default data handling for dictation; sharing recordings is an optional choice on Free, Pro, Max, and Ultra plans.